**Handover note: adding a Python SPIRE workload to our Claude API setup**

Welcome to the platform team. Our services authenticate to the Claude API with Workload Identity Federation, presenting a JWT-SVID (the signed token SPIRE issues) in exchange for an access token.

Start in the Claude Console on the Workload identity page, `platform.claude.com/keys/workload-identity`. Click **Connect workload** and pick **Custom OIDC**. The wizard registers the federation issuer, creates a service account and creates the federation rule. You can send the same values to the Admin API instead.

The rule joins an issuer (`"issuer_id": "fdis_..."`), a service account (`"target": {"type": "service_account", "service_account_id": "svac_..."}`) and a workspace (`"workspace_id": "wrkspc_..."`). Ours use `"oauth_scope": "workspace:developer"`.

Take care with `subject_prefix`. It is matched as opaque text against the token's `sub`, which is the SPIFFE ID. Begin with the exact ID, for example `spiffe://prod.example.com/ns/inference/sa/worker`. The looser `spiffe://prod.example.com/ns/inference/*` is right only when every workload registered under that path should map to one Anthropic service account. More complex patterns belong in a Common Expression Language (CEL) `condition`.

On the workload side, the spiffe-helper sidecar keeps a fresh JWT-SVID in a file. Set these variables:

- `ANTHROPIC_IDENTITY_TOKEN_FILE=/var/run/secrets/anthropic.com/token`
- `ANTHROPIC_FEDERATION_RULE_ID`, set to the rule's `fdrl_...` ID
- `ANTHROPIC_ORGANIZATION_ID`
- `ANTHROPIC_SERVICE_ACCOUNT_ID`
- `ANTHROPIC_WORKSPACE_ID`

The Anthropic Python SDK client then takes no arguments:

```python
import anthropic

client = anthropic.Anthropic()

message = client.messages.create(
    model="claude-opus-5-6",
    max_tokens=1024,
    messages=[{"role": "user", "content": "Hello, Claude"}],
)
```

The SDK opens the token file at each exchange, so the most recently rotated SVID is always the one presented.